**Glossary: terms for long-running Claude API requests**

**Idle connection drop.** Some networks close a connection that has been idle, after a period that varies. A non-streaming Messages API call with a large `max_tokens` is exposed to this: it can fail or time out before any response from Anthropic arrives.

**Long-running request.** A call that takes a long time to finish. The streaming Messages API or the Message Batches API is the recommended route, above all for requests over 10 minutes.

**Message Batches API.** An interface whose results you collect by polling. Because nothing depends on one unbroken connection, it helps manage the risk of an unreliable network.

**Final message.** The complete `Message` object that the SDK assembles from a stream when you have no use for individual events. It is identical to what a non-streaming call returns. The Python SDK provides it through `get_final_message()`:

```python
client = anthropic.Anthropic()

with client.messages.stream(
    max_tokens=128000,
    messages=[{"role": "user", "content": "Write a full history of canal engineering."}],
    model="claude-sonnet-5",
) as stream:
    message = stream.get_final_message()

print(next(block.text for block in message.content if block.type == "text"))
```

The last line prints the first content block whose type is `text`.

**Server time limit.** A limit on the API side that a request can reach. Without Resumable Messages, reaching it ends in a `timeout_error`.

**Resumable Messages.** A beta feature that you enable. Once it is on, a request that reaches the server's time limit finishes with a 200 response, though exceptions exist.

**`server_timeout`.** The `stop_reason` value in that 200 response, written `stop_reason: "server_timeout"`. It appears in place of the `timeout_error`.